# Postmortem: The Overnight Climb That Stopped at Round Four

**What we ran.** We used the `/claude-api hillclimb` workflow to raise accuracy on our Claude-powered ticket router. The workflow repeats a cycle against a fixed eval: read failures, change something, run again. It first sized one full pass for us as N cases × R reps on our model, with an estimate in minutes. Ours was 120 cases × 3 reps, about 25 minutes. It then asked how many rounds to run before checking back in, and we took the recommended "until plateau" option.

**What we expected.** We thought the loop would run until accuracy went flat. A plateau means that the target improved by less than a threshold, delta, for K consecutive rounds. K must be at least 3, because two flat rounds are too few to justify the call. We had set delta above the eval's measured noise floor, since a threshold finer than the eval can resolve never fires honestly.

**What happened.** Accuracy was still climbing in round four, but latency got worse by more than noise. Latency was a guardrail, a recorded metric that must not regress outside noise. In "until plateau" mode, that kind of regression also ends the loop and produces a report, plateau or no plateau. The stop was correct behavior.

**What we misread.** One engineer expected to be consulted after each round. The single answer about rounds is both the stopping condition and the check-in cadence, and the loop works autonomously between check-ins.

**Change for next time.** While we investigate latency, we will use "one round at a time", which proposes, runs, reports and asks again, so we can steer every change. Afterward we may switch to "N rounds", where we type a number and the loop runs that many, reports, and asks whether to continue.